A staff engineer has inherited a huge, old codebase in which a small edit in one corner can break something far away, and she doubts an AI model could cope with it. Supermetrics put Claude to that kind of test before asking customers to rely on it, starting with its hardest internal problems. The toughest was its own monolith, a sprawling codebase of code built up over years for realtime data crunching. In Anthropic's case study, CTO Duleepa Wijayawardhana reported the outcome in measured terms: "We can now use Claude against a very custom monolith with a fair amount of accuracy." He described Claude reasoning over a code base where a small change in one part might have unexpected effects elsewhere.